The value of `deletion_protection` that counts for the Anthropic Terraform provider is the one stored in state. While that stored value is on, the provider refuses to destroy or replace the resource. Two consequences follow. A single apply can't switch protection off and also destroy the resource. Deleting the resource block doesn't lift the protection either, which sets it apart from Terraform's own setting:

```hcl
lifecycle { prevent_destroy = true }
```